**Q: My plan is to have a bot in one Zoom Video SDK session send commands to a bot sitting in another session. The command channel handles that, right?**

No, it doesn't. The command channel, the Zoom Video SDK feature for passing custom messages between participants, is session-scoped. The Linux guide in the partner-built Zoom plugin (part of Anthropic's knowledge-work-plugins repository) marks this as important: "It does NOT span across different sessions." Its table of limits repeats the point and gives the scope as "Same session only."

A broadcast with `sendCommand(nullptr, msg)` therefore goes to the participants of the sender's own session, and a targeted `sendCommand(user, msg)` has the same boundary. Two bots can exchange commands over this channel only while both are participants in one session.